A medical writer has to send the study team one document containing the whole protocol. Her project folder holds several Markdown files, and she isn't sure which contains only the newest part and which contains everything.

Step 4 of the clinical-trial-protocol skill, part of Anthropic's life-sciences repository, writes protocol text to two places. It creates a new file, `waypoints/04_protocol_operations.md`, containing Sections 8-11, the operational, assessment and statistical sections. It then concatenates all protocol sections into `waypoints/02_protocol_draft.md`.

The combined document is therefore `waypoints/02_protocol_draft.md`. A reviewer interested only in Step 4's additions can read `waypoints/04_protocol_operations.md`. The earlier pieces have their own files: Sections 1-5 are in `waypoints/02_protocol_foundation.md` and Sections 6-7 are in `waypoints/03_protocol_intervention.md`.